A school's AV technician starts linking a classroom display to Zoom, gets called away for half an hour, and returns to find the sign-in can no longer be finished. The cause is the lifetime of the device code in Zoom's Device Authorization Flow: it expires in 15 minutes, so the user must complete authorization quickly. After that, polling the token endpoint returns `expired_token`, and the flow must be restarted.

The Zoom plugin's OAuth flows guide in anthropics/knowledge-work-plugins stops polling at that point and rejects with an error:

```javascript
if (errorCode === 'expired_token') {
  // Device code expired (15 minutes), restart flow
  reject(new Error('Device code expired. Please restart authorization.'));
}
```

Restarting means the display again requests a device code from `https://zoom.us/oauth/devicecode` and shows the technician the user code that comes back.